Quiz banks for a driving-school app used to come back as plain text, and long ones continued without trouble. Then the developer added an output format to get structured questions, and some cut-off responses arrived with no way to continue.

The app relies on Resumable Messages, a Claude API beta (header `resumption-2026-10-08`) that can pause a long turn and return a resumption token. Some requests pause at fewer points, including those with an output format or a strict tool. Such a request can stop with no token.

Plan for that path. After each response, check whether `stop_details.resumption` has the type `available`. If it doesn't, stop resuming and follow the handling for the `stop_reason`, such as `max_tokens`. A block that was cut off is left out of `content`, so keep its incomplete text in case the turn has to continue without a token.